# Lab briefing: experimenting with Dreaming instructions

**Setting.** This lab follows the check-in from Anthropic's "Agents that remember" workshop (Code with Claude 2026). Dreaming is the Claude Managed Agents batch job that distills an existing memory store and past session transcripts into a new store. The workshop requires research preview access.

**The variable.** A dream accepts an optional steering prompt that shapes how it organizes what it extracts. The `ant` CLI passes it as `--instructions`. In the Console, the field is enabled with the **Use custom instructions** toggle when creating the dream. The workshop starts from this prompt: "I am attending CwC, and I want to remember what I've learned."

**Suggested experiments.**

- Change the instructions and rerun the dream.
- Create more sessions with the memory store attached, then run Dreaming over them.
- See how the modifications to memory differ when the instructions change.

**How to observe.** The Console has two views of the result. A snapshotted comparison is reached through the link in the dream detail, and it shows the changes that the dream made. A live comparison is available in **Memory Stores**, where different output stores can be compared against one another. The workshop's questions are how the files were reorganized compared with the live store, meaning the store that the agent had been writing to during sessions, and whether anything is surprising.

**After the lab.** The take-home task moves the exercise to your own domain. Create a memory store, attach it to your own Managed Agent and dream over the last week of sessions. Documentation is at platform.claude.com/docs/en/managed-agents/memory for memory stores and platform.claude.com/docs/en/managed-agents/dreaming for Dreaming.